**Skipping outcomes for my Q&A bot on Claude Managed Agents feels risky. Surely I should at least add a second agent to verify each answer?**

Leave that out too. A Q&A, support or solver agent should run on plain `user.message`, with no outcome (a rubric-graded goal) per answer, no checker agents and no client-side loop that re-checks replies. This holds however much accuracy matters. The dividing line is whether a request becomes its own deliverable. An agent that opens one PR per issue produces a deliverable each time, so that request's session still gets a `user.define_outcome`. A reply or a short answer does not count as a deliverable and gets none.